Adaptive thinking, the Claude API mode where the model decides when and how much to reason, is unavailable on Claude 4.5 and earlier models. Those models offer extended thinking alone, configured as `thinking: {type: "enabled", budget_tokens: N}` with a budget the developer sets. Getting adaptive thinking means migrating to a more recent model. Until that migration happens, requests to Claude 4.5 and earlier models should retain their extended thinking configuration.